A customer has revised a housing drawing, changing one bore. The process planner has good recorded hours from jobs run to the earlier drawing and asks whether they are all useless now.

The `quote-build` skill in Anthropic's Claude for Manufacturing plugin decides this operation by operation. Actuals carry the revision the job ran to, where that was recorded. If the revision history names a change to something an operation cuts or holds, the older actuals are only a cross-check for that operation and are not its basis, the figure the operation rests on.

Operations the change did not touch keep those actuals at rung 2, the closed-job actuals level of the skill's hours ladder, labelled with the revision they ran at. The boring operation loses them as a basis, while untouched operations keep them.